**Q: Someone told me an unquoted `${CLAUDE_PLUGIN_ROOT}` in a Claude Code plugin hook can break things. Is that true, and does any tool warn about it?**

It is true. A shell-form hook that leaves `${CLAUDE_PLUGIN_ROOT}` unquoted breaks when the plugin's path contains spaces. Claude Code 2.1.281 added a warning for this case to `claude plugin validate`, so validating the plugin flags the unquoted variable, and the remedy is to put quotes around it in the hook.

The same release improved the errors shown when a plugin's hook fails. Those hook-failure errors now name the offending plugin, which tells you which of your installed plugins to look at.